# Glossary: four terms for reading Anthropic SDK traces

The Anthropic SDK can emit OpenTelemetry spans, which are timed records of work, for the requests it sends and the tools it runs. These terms come up when you read those traces.

**Propagator.** The OpenTelemetry component that writes tracing headers onto outgoing requests. The Anthropic SDK uses the propagator that your application registered, so that registration controls what reaches the Claude API. A `traceparent` header appears only when the W3C trace context propagator is registered. If the propagator writes baggage as well, your baggage goes to the API with every request. Registering only the W3C trace context propagator sends trace context and leaves baggage out.

**Baggage.** Key-value pairs carried in a request's W3C `baggage` header. An entry named `user.id` sets `user.id` on the Claude API's spans for that request, which ties them to one of your end users. Send an opaque value such as `4f2a`. To protect user privacy, the API drops a `user.id` with an email address in it, and it doesn't set the attribute for an organization that has a HIPAA or FERPA data-handling restriction with Anthropic.

**Sibling span.** A span at the same level as another span. Any span that you start while reading a stream is a sibling of the SDK's `anthropic.messages.create` span and never its child. One span of your own, started before the call and kept open through the read loop, groups them all with the request.

**`anthropic.environment.work`.** The span for one work item in a Managed Agents self-hosted sandbox. The environment worker in the Python, TypeScript, and Go SDKs emits it, with a span beneath it for every tool it runs and every request it sends. When the worker sends a tool result, the API span of that request nests under its SDK span.